**Code review: a Python usage report for a Claude Enterprise organization**

The script calls the Claude API's beta endpoint `GET /v1/organizations/analytics/usage` over HTTP. The endpoint needs the `read:analytics` scope or an Admin API key and rejects organizations with HIPAA readiness enabled.

```python
import os
import requests

URL = "https://api.anthropic.com/v1/organizations/analytics/usage"
HEADERS = {
    "anthropic-version": "2026-10-21",
    "anthropic-beta": "analytics-usage-cost-2026-08-24",
    "Authorization": f"Bearer {os.environ['ANTHROPIC_API_KEY']}",
}
params = {
    "starting_at": "2026-09-01T00:00:00Z",
    "group_by[]": ["rbac_group_id", "workspace_id"],
}

org_total = http_calls = 0
while True:
    body = requests.get(URL, headers=HEADERS, params=params).json()
    for row in body["data"]:
        if row["group"]["workspace_id"] is None:
            continue
        org_total += row["usage"]["total_tokens"]
        http_calls += row["usage"]["requests"]
    if not body["has_more"]:
        break
    params = {"page": body["next_page"]}
```

**1. `org_total` can overcount.** With `rbac_group_id` (the team dimension), a member of several groups has their full usage counted in each group's row. The rows overlap and can sum to more than the organization's usage. Take the total from the same query with no `group_by[]`.

**2. The `continue` discards this organization's data.** A Claude Enterprise organization's default workspace is its only workspace, and usage there has a null `workspace_id`. A Claude Platform organization differs: even its default workspace has a tagged ID.

**3. `http_calls` is misnamed and can crash.** `usage.requests` is a number or null. It counts API requests, except for sandbox or code-execution events, where it counts execution spans. Those rows surface with `product: null`.

**4. The last line drops the query.** The cursor goes in `page` with every other parameter unchanged, so write `params["page"] = body["next_page"]`.

**5. HTTP 410 is not handled.** A cursor can expire once the underlying data refreshes. Reset the counters, remove `page` and restart from the first page.